**Q: Azure-hosted Foundry deployment here. Which Claude models accept the `compaction` parameter?**

Seven models. On Microsoft Foundry (hosted on Azure), on-demand compaction is available in beta through the Messages API for:

- Opus: Claude Opus 5.5, Claude Opus 5, Claude Opus 4.8
- Sonnet: Claude Sonnet 5.6, Claude Sonnet 5.5, Claude Sonnet 5
- Haiku: Claude Haiku 5.5

On-demand compaction lets your application decide when a conversation is summarized. You send the conversation with `"compaction": {"type": "summarize"}` and the `compact-2026-09-04` beta header, and Claude returns a single `compaction` block holding the summary and a signature, with no reply. Later requests put that block first in `messages`, unchanged, and need the same header. This list applies to the Azure-hosted offering only; Microsoft Foundry (hosted on Anthropic) supports more models.